Tomás handles procurement legal work and has just saved a vendor's AI contract as a PDF. He has the ai-governance-legal plugin from Anthropic's claude-for-legal repository and wants to start a review. The skill he needs, vendor-ai-review, takes either a vendor name or an attached contract as its argument. The skill's own example looks like this:

```
/ai-governance-legal:vendor-ai-review openai-enterprise-agreement.pdf
```

The skill's description also names everyday situations in which it should be used. These include a user attaching vendor AI terms, or saying things such as "review this AI agreement", "check OpenAI terms", "vendor sent an AI addendum" or "is this AI contract okay". If Tomás wrote to Claude that the vendor sent an AI addendum, his request would match one of those listed phrases.